**Q: With sandbox auto-allow on in Claude Code, I assume an `rm` aimed at my home directory skips the usual safety check. True?**

Not from version 2.1.116 onward. That Claude Code release included a security fix so that sandbox auto-allow no longer bypasses the dangerous-path safety check, which guards removals aimed at critical locations. The fix applies to `rm` and `rmdir` commands targeting `/`, `$HOME` or other critical system directories. Your assumption describes the bypass that the release closed. After the fix, having sandbox auto-allow active doesn't exempt such a command, and a removal pointed at your home directory or the filesystem root still goes through the dangerous-path check.